**`agent_id` and `parent_agent_id` on model request spans**

`agent_id` on Claude Code's `claude_code.llm_request` span (beta tracing) identifies the subagent or teammate that issued the API request, and it is absent when the main session made the request. `parent_agent_id` identifies the agent that spawned the requesting agent. It is left off for the main session and also for agents that the main session spawned directly.